**What comes back after deleting a Message Batch?**

*New to the Claude API here. When I delete a batch, I assumed I'd get an empty response. Is there anything to parse?*

There is a JSON body. In the beta API reference, the Delete a Message Batch endpoint (`DELETE /v1/messages/batches/{message_batch_id}`) returns an object of type `BetaDeletedMessageBatch`. A successful call with status 200 looks like this example:

```json
{
  "id": "msgbatch_013Zva2CMHLNnXjNJJKqJ2EF",
  "message_batch_id": "msgbatch_013Zva2CMHLNnXjNJJKqJ2EF",
  "type": "message_batch_deleted"
}
```

In this example, `id` and `message_batch_id` both hold the batch's ID, and `type` is `message_batch_deleted`. Deletion works only for a batch that has finished processing, so cancel an in-progress batch before trying to delete it.